A progress notification can affect request timeouts in the Model Context Protocol (MCP), specification version 2026-07-28. On receiving one that corresponds to a request, an implementation MAY reset that request's timeout clock, because the notification implies that work is actually happening. The reset has a limit: implementations SHOULD always enforce a maximum timeout regardless of progress notifications, which limits the impact of a misbehaving client or server.